A front-end developer wiring Zoom calls into a desktop tool for a yoga studio's online classes wonders when it is safe to let the user enter the class. The Zoom plugin, a partner-built plugin in Anthropic's knowledge-work-plugins repository, sets out four ordered steps for an Electron app in its Meeting SDK authentication pattern:

1. Initialize the SDK.
2. Send the SDK JWT, the short-lived token generated by the backend, to the auth module.
3. Wait for the auth callback to report success.
4. Continue to joining or starting the meeting.

The order matters for her question: joining or starting the meeting is the last step, and it comes only after the auth callback has confirmed success. Sending the token is not enough by itself; the app waits for that confirmation first.